To keep requests lean, the developer of a restaurant operations assistant removed the seldom-used supplier functions from the request entirely. Now Claude cannot place a reorder when a manager asks, because it has no way of knowing those functions exist.

The tool search tool on the Claude API (Claude 4.5 and later models) keeps such tools reachable while holding them out of the context window. Enabling it takes three things: include a search tool in `tools`, provide every definition in that array including deferred ones, and set `defer_loading: true` on tools that shouldn't load up front. In Python:

```python
tools = [
    {"type": "tool_search_tool_bm25_20251119", "name": "tool_search_tool_bm25"},
    {
        "name": "reorder_supplies",
        "description": "Reorder an ingredient from a supplier",
        "input_schema": {
            "type": "object",
            "properties": {"item": {"type": "string"}},
            "required": ["item"],
        },
        "defer_loading": True,
    },
]
```

The flag controls what enters context, while the full definition still travels with the request.